A vinyl record appraisal service already limits its web lookups to approved marketplaces in single API requests. The team now wants a long-running agent and asks how much of that setup carries over.

Claude Managed Agents (beta, header `managed-agents-2026-04-01`) uses the same field names as the Messages API server tools: `allowed_domains` and `blocked_domains`. They are set on the `web_search` and `web_fetch` entries of the agent toolset. Four things differ and need checking during the move:

1. A list holds no more than 64 domains.
2. A `web_fetch` domain cannot carry a path, so `example.com/vinyl` becomes `example.com`.
3. Every domain has to be ASCII.
4. The toolset offers no `max_uses`, `citations`, or `cache_control`.

A `web_search` domain may still have a path suffix, although plain hostnames are preferred there too.